Tired of rotating a long-lived key by hand, the maintainer of a board-game rules assistant wants its backend to sign in with short-lived credentials. Before opening the Claude Console, she should look at where the backend sends its requests.

If the traffic goes straight to the Claude API, Workload Identity Federation (WIF) fits. With WIF, the workload presents a signed JWT from an identity provider the team already runs and receives a short-lived Anthropic access token in return. The WIF setup steps are written for this direct case.

A backend that calls Claude through a cloud platform's own endpoint needs something else: that platform's credentials. Claude Models on Google Cloud (Anthropic managed) is one example, and it authenticates with Google Cloud credentials. Had the rules assistant been built on that endpoint, she would skip the WIF setup and use her Google Cloud credentials instead.